To review the license terms of Claude Code's self-hosted Agent Proxy, you have two places to look. At download time, Claude Code prints the license and beta notices, and a proxy running as a service has them in its log. After the first download, files are also on disk: start from the proxy account's `$XDG_DATA_HOME` (`~/.local/share` by default) and open `claude-agent-proxy/versions/<version>/`, where `LICENSE.txt` and `THIRD_PARTY_NOTICES.txt` are stored next to the proxy.